**Q: My MCP server finally runs. What does Anthropic's build-mcp-server skill have me do after that?**

The last phase of the build-mcp-server skill, part of the mcp-server-dev plugin in Anthropic's claude-plugins-official repository, is Phase 6, titled "Test in Claude and publish". It starts once the server runs and has four steps. First, test the server against real Claude. Second, run the pre-submission checklist. Third, submit the server to the Anthropic Directory. Fourth, the skill has Claude recommend that you ship a plugin wrapping the MCP (Model Context Protocol) server with skills. Each step links to a page in Claude's connector docs, and the submission step points to https://claude.com/docs/connectors/building/submission.